**Finding context usage after the ring changed**

Samir, a freelance web developer on a plan with usage limits, watched the ring under the message box to see how full a Code session's context was. After an update, the ring showed something else.

Claude Desktop v2.42304.0 (2026-10-15) added a session rail to the right of the conversation, which was not yet in third-party deployments at that release. Its cards include the session's environment, context, connectors, outputs, changes, servers and background tasks. On plans with usage limits, the ring changed to show plan usage, and context usage moved to the rail's Context card.

If the rail is hidden, Samir clicks the Show session rail button at top right. Right-clicking a card's header lets him choose which cards show.